# Choosing an activity type for questions about chats and artifacts

The Compliance API lists activities at `GET /v1/compliance/activities`, and its `activity_types[]` query parameter filters them by type. That parameter cannot be combined with `exclude_activity_types[]`. The right type depends on the question being asked.

**Who changed how a conversation is configured?** Filter on `claude_chat_settings_updated`. The record gives the conversation's tagged ID in `claude_chat_id` (for example "claude_chat_01HX..."). It can also give the chat's project in `claude_project_id`, which is optional and may be null.

**Which conversations were shared as snapshots?** Use `claude_chat_snapshot_created`, written when a user creates or shares a chat snapshot. Every record has a `claude_chat_id` string and a `claude_chat_snapshot_id` string.

**Who made their own copy of an artifact?** Use `claude_artifact_duplicated`. A user who can view an artifact duplicates it into a new one that they own, and that user is the `actor`. The original is left unmodified. Read the IDs carefully: `claude_artifact_id` is the new, independent copy, while the original is `source_claude_artifact_id`. The optional `source_claude_artifact_version_id` tells which version was copied.

**When was a document or file exported?** Use `claude_artifact_exported`. It covers these cases:

- A person exports a Claude Docs document from its page on claude.ai.
- A person saves a file from an artifact's page.
- A person sends a Claude Docs, Sheets or Slides file to Google Drive.
- Claude, or an artifact's code, exports a document through the Claude Docs connector.

This type does not give an exact count of exports. A single export can record more than one activity, and some exports made by an artifact's code are not recorded.